Read-only attributes appear in four nested schemas, `slack_channel`, `slack_grid_channel`, `slack_parent_channel` and `slack_workspace`, while a pair of sibling schemas named `default` and `slack_default` carry no listed attributes at all. Together these six make up the contents of `sources.reply_mode`. That group belongs to `anthropic_beta_claude_tag_slack_workspace`, the resource for a connected Slack workspace in the beta Anthropic Terraform provider.